# Code review: a cap-management script for the Claude apps gateway

The pull request adds this shell script, which calls the admin API of a Claude apps gateway.

```bash
GW=https://claude-gateway.internal.example.com
AUTH="x-api-key: $GATEWAY_ADMIN_WRITE_KEY"

# set a $500 monthly default
curl -sS "$GW/v1/organizations/spend_limits" -H "$AUTH" \
  -H "Content-Type: application/json" \
  -d '{"scope": {"type": "organization"}, "amount": "500", "period": "monthly"}'

# remove the contractors cap
curl -sS -X DELETE "$GW/v1/organizations/spend_limits/contractors" -H "$AUTH"

# spend per group; sum the rows for the org total
curl -sS -g "$GW/v1/organizations/analytics/cost?group_by[]=rbac_group_id" -H "$AUTH"

# TODO: approve pending spend_limit_increase_requests
```

**The amount is off by a factor of 100.** Cap amounts are whole-number strings of USD cents, as in Anthropic's Admin API. `"500"` means $5, and $500 is `"50000"`. USD is the only option, since `POST` answers any other `currency` with `400`.

**The delete uses a group name.** The path takes the cap's own ID, prefixed `spl_`. A `GET` on the same path shows that cap before you remove it. Success returns `{type: "spend_limit_deleted", id}`.

**The cost call lacks `starting_at`.** That timestamp is mandatory, and a single report covers at most 31 days from it, in USD cents. Note in the script that the endpoint requires gateway v2.1.317 or later.

**Summing group rows double-counts.** Someone in two groups appears in both groups' spend. Set `group_by[]` to `actor` for per-developer rows.

**Drop the TODO.** Anthropic's `spend_limit_increase_requests` endpoints aren't served by the gateway.

**Add error handling.** Parse the `{type: "error", error: {type, message}, request_id}` envelope, and log the `request-id` header that admin responses carry on success as well as failure.